Conference attendees upload slide handouts as PDFs to an event app, which should show a short recap of each talk. The C# backend already has each handout as a base64 string, and the developer is searching for where to declare the file's MIME type when sending it to Claude.

With the Claude C# SDK, nothing has to be declared. PDF input uses a `DocumentBlockParam` whose source is a `Base64PdfSource`, and that class sets `MediaType = "application/pdf"` and `Type = "base64"` automatically. The developer supplies only `Data`. The document block and the instruction travel together in one user message:

```csharp
new UserMessageParam {
    Content = new List<ContentBlockParam> {
        new DocumentBlockParam { Source = new Base64PdfSource { Data = base64String } },
        new TextBlockParam { Text = "Summarize this PDF" },
    },
}
```

That message is then placed in the request's `Messages`.